**Choosing between the programmatic and manual MCP tunnel installs**

A Docker Compose deployment of MCP tunnels on Claude Platform (research preview) follows one of two flows. They differ in who obtains the tunnel token and who handles certificates.

*Use programmatic access when the host has an OIDC identity provider.* This is the recommended flow. A `setup` service authenticates through Workload Identity Federation, fetches the token, generates a certificate authority (CA) and server certificate, and registers the CA with Anthropic. You read its results from files with `export TUNNEL_DOMAIN=$(sudo cat data/tunnel-domain)` and `export TUNNEL_TOKEN=$(sudo cat data/tunnel-token)`, and after writing the proxy config you run `docker compose up -d`. The federation tokens are short-lived, with a default lifetime of 1 hour, and they expire automatically, so once setup finishes there is nothing to revoke.

*Use the manual flow when **Set up programmatic access** was not turned on, or for local development and testing.* Its compose file has no `setup` service, so these jobs fall to you:

1. Open the tunnel detail page in the Claude Console. Copy the **Domain**, which looks like `abcd1234.tunnel.anthropic.com`, and click the eye icon beside **Token** to fetch the token. Export them as `TUNNEL_DOMAIN` and `TUNNEL_TOKEN`.
2. Create a CA and a server certificate with `openssl` 1.1.1 or later.
3. Register the CA on the same page under **Certificates** by clicking **Add certificate**. You can upload `data/ca.crt`, since the dialog takes `.pem`, `.crt` and `.cer` files, or paste the file's contents. The **Needs certificate** badge beside the tunnel name clears when a certificate is registered.

A host without an OIDC identity provider should use the manual flow.